Finding a call time for a lead does not have to put anything on the calendar. A proposal can simply show which 30-minute openings exist over the next 2 business days, three of them in one sample, and leave the owner to pick one and book it directly, with no event created on the owner's behalf. Anthropic's Small Business plugin shows this in the happy-path example for its lead-triage skill.